**From v0 to v1: the life of a mocked connector in launch-your-agent**

Anthropic's launch-your-agent skill for Claude Code scopes a first version (v0) of an agent on Claude Managed Agents and plans larger work for later versions. A connector that can't be wired yet passes through these stages.

**Deciding.** The skill tells Claude to keep the capability and to avoid pretending that it is live. The connector is mocked visibly, so v0 acts as though it were present and the later version is a swap and not a redesign. The skill's phrase is "design now, wire later."

**Choosing a shape.** Template JSON schemas exist for `slack.post_message`, `email.create_draft` / `email.send`, `issue.create`, `webhook.post`, `calendar.create_event`, `crm.create_note` and `broker.place_order`. They hold only the fields that matter, are meant to be extended for the founder's real system, and work as an outbox payload shape, a custom tool's `input_schema`, or both. An issue for Linear, Jira or GitHub Issues needs `title` and `description_markdown`, with `priority` limited to `urgent`, `high`, `medium` or `low`. A webhook to the founder's backend needs `url` and `json_body`, and uses `POST` unless `method` is `PUT` or `PATCH`. A calendar event needs `title`, `start_iso` (ISO 8601 with timezone) and `end_iso`. A CRM note needs `entity` and `note_markdown`.

**Running v0.** With the outbox mock, in which would-be actions are saved as JSON files, the system prompt gains one line: "You cannot send/post X directly yet. For each action you would take, write the exact payload to the outbox instead." A rubric criterion checks that every payload is complete and matches the schema.

**Swapping in v1.** The MCP server is added to `mcp_servers`, together with a vault credential and an `always_ask` gate, and the outbox instruction is removed. Existing payloads map 1:1 onto the real tool's arguments.